Five strings can name a member's new organization role in a call to the Claude API's Update User endpoint: `"user"`, `"managed"`, `"developer"`, `"claude_code_user"` and `"billing"`. The organization type decides which ones are allowed. Console and API organizations take `user`, `developer`, `billing` and `claude_code_user`, while Claude Enterprise organizations take `user` and `managed`. The chosen string goes in the JSON body of `POST /v1/organizations/users/{user_id}` under the parameter `role`.